**The RingCentral plugin for Claude: scope and skills**

The Claude marketplace on claude.com lists a RingCentral plugin that works with two RingCentral services, phone and Team Chat. According to its listing, the plugin lets a user review calls, voicemail, SMS and faxes, and find colleagues. It also manages messages, tasks, notes, events, teams, webhooks and Adaptive Cards.

The listing shows the plugin's contents as named skills, each described by the job it does. The listed skills include call-followup-email, call-recap, colleague-lookup, communications-brief, fax-inbox and manage-adaptive-cards. Two of them illustrate how the broad summary turns into specific, bounded behavior.

Finding colleagues is the job of colleague-lookup. It accepts a name, a department, a job title or a phone number, and it searches two places: the company directory and the personal contacts of the authenticated RingEX Phone user. A search can return several people, and in that case the skill disambiguates among the matches.

Adaptive Cards in RingCentral Team Chat are handled by manage-adaptive-cards, which covers four operations for the authenticated user: composing a card, posting it, updating it and deleting it. The skill operates within what the listing calls the supported contract. That contract fixes the card version at 1.3 and permits just two action types, Action.OpenUrl and Action.Submit. A card that relies on a different version or another action type falls outside it.